**Is a federated token required to call the sessions API?**

No. Seeing a cURL request read an access token from `ANTHROPIC_AUTH_TOKEN` can suggest that Workload Identity Federation is mandatory for Claude Managed Agents, which is in beta. It isn't: more than one type of credential works for session requests on the Claude API. A developer who already has an API key, for example, holds a credential that the API accepts.